Who asked for a directory connector, when they asked, and how the request was decided all come together in one response object. The requesting member is in `actor` as a `user_actor`, the moment of the request is in `created_at` (RFC 3339), the connector is in `directory_connector_id`, and the outcome is in `status`, `resolution_id`, `resolved_at` and `resolved_by`. Objects of this shape have `type` `connector_request_requester` and fill the `data` array of List Connector Request Requesters, a Claude API endpoint in the beta Connectors API for Claude Enterprise organizations without HIPAA readiness enabled.